**I hop between Google Cloud and AWS setups for Claude in one terminal. What must I clear so that `ant` really uses Claude Platform on AWS?**

Clear everything that ranks above the AWS settings in the `ant` CLI's credential order, where the first match wins:

```sh
unset ANTHROPIC_API_KEY ANTHROPIC_AUTH_TOKEN ANTHROPIC_PROFILE
unset ANTHROPIC_GOOGLE_CLOUD_PROJECT ANTHROPIC_GOOGLE_CLOUD_WORKSPACE_ID ANTHROPIC_GOOGLE_CLOUD_LOCATION
ant auth status
```

Also leave `--profile` off your commands and set no Workload Identity Federation variables. Each of these outranks the Claude Platform on AWS settings, so a single leftover Google Cloud variable is enough to take priority. With `AWS_REGION` and `ANTHROPIC_AWS_WORKSPACE_ID` in place on `ant` 1.42.0 or later, `ant auth status` confirms whether AWS is the active credential.